**Claude Mythos 5.1 rejects edited history on Vertex. Same everywhere?**

*Trying to predict behavior before we add platforms, and we also run Claude Fable 5.1.*

It depends on model and platform. The history-editing check returns a 400 when a resent thinking block follows a changed system prompt, tool list or earlier message.

Claude Mythos 5.1 enforces it for every account on the Claude API, Vertex and Foundry. On its other platforms, and on Claude Fable 5.1 and Claude Opus 5.5, the outcome follows `thinking.block_binding.prefix_mismatch_behavior` (beta `thinking-binding-controls-2026-08-01`). With `"error"` the 400 always comes. With the field unset it's possible but not guaranteed, so an edited request that passes there doesn't show the edit is safe.